Owen wants one dashboard that joins his API's request logs with the logs from scripts that fire as Claude Code sessions start and stop. The join returns nothing, although the identifiers look nearly identical.

The two sources use different prefixes. In a Claude Code self-hosted environment, a public beta on Team and Enterprise plans, the session token's `ccr:session_id` claim holds the session ID in `cse_...` form. It is the same value as the suffix of the `sub` claim (`ccr:session:<session_id>`) and the same string as `CLAUDE_CODE_REMOTE_SESSION_ID`, so those match without conversion.

Lifecycle hooks receive `CLAUDE_RUNNER_SESSION_ID` instead. To match the claim to it, Owen replaces the `cse_` prefix with `session_`. In Python, with `payload` holding the verified token's claims:

```python
runner_session_id = "session_" + payload["ccr:session_id"].removeprefix("cse_")
```